**Got a 409 and a 429 from the Claude API last week. Had the Ruby gem already tried again before raising, or is that my job?**

Both statuses are on the Anthropic Ruby SDK's automatic retry list. By default it retries up to two times, for three attempts in all, on these failures:

- connection errors
- timeouts
- 408 Request Timeout
- 409 Conflict
- 429 Too Many Requests
- 5xx server errors

One exception applies. When a response includes an `x-should-retry` header, whose value is `true` or `false`, the SDK obeys the header instead of the status code. A 409 or 429 sent with `x-should-retry: false` is therefore not retried.